A `tsconfig.json` file signals TypeScript, a `go.mod` file signals Go, and a `requirements.txt` file signals Python. Project files like these decide which language's Claude API documentation Claude loads. A repository with a Python backend and a TypeScript frontend uses multiple languages, so Claude puts the question to the developer: which one applies? This automatic detection belongs to the `claude-api` Agent Skill, the open-source skill that supplies Claude with Messages API and Managed Agents (beta) reference material.